A science teacher using Claude for Teachers wants a little desktop tool that sorts worksheet files into folders by class. A friend whose employer has a HIPAA-ready Claude configuration wants a desktop meeting timer. Neither can get it working.

Both are reaching for Install as app, the Claude Desktop beta feature that installs an artifact as an app with its own window and icon, and both hit limits that apply at its beta launch.

Full access, the permission that lets an app run programs and read, change, or delete files, isn't available in Claude for Teachers or to K-12 organizations, so the worksheet sorter can't get it. Installing apps may also be off or unavailable there. For the friend, the limit is broader: installed apps aren't available to organizations with HIPAA-ready configurations at all.